**Blocking a model that the Claude Code allowed list permits**

An admin may want to keep one particular model out of use in Claude Code although the organization's list of available models lets it through. That list is the `availableModels` setting, and being allowed there does not guarantee that a model can be used. Admins can override the permission for specific models with a separate managed setting, which Anthropic named `deniedModels`.